A contractor has just finished her stint at a community theatre's box-office project, which uses Claude Managed Agents. The remaining developer has two chores: add a notification address for a new server, and replace the signing secret that the contractor once handled. He searches the SDK for methods that do either and finds nothing.

Both chores happen in the Console. Managed Agents webhook endpoints, the HTTPS addresses to which Anthropic posts state changes, are registered on the page Manage -> Webhooks, and rotation of the signing secret is supported from that same page. No programmatic endpoint-management API exists yet, so a script cannot do this work.

When he creates the endpoint, its `whsec_`-prefixed secret is shown once and has to be stored then. The SDK's `client.beta.webhooks.unwrap()` reads the secret from the `ANTHROPIC_WEBHOOK_SIGNING_KEY` environment variable, so the value on the server must match the endpoint's current secret.